**How often does the server sync a session's clone with the remote?** I'm planning a long-running session in self-hosted Claude Managed Agents on a busy repo and want to know the refresh interval.

There is no interval, because the self-hosted server doesn't refresh a session's clone at all. The session starts with the repository cloned in its sandbox, and commits that reach your Git host later come in when the agent fetches them. On a busy repository, tell the agent to do so whenever current code matters, for example:

```text
Fetch the newest commits before you continue the review.
```